An unlisted visitor to an unpublished OAuth app goes through two stages. First, they read a notice that the app is in testing, because only people on the **Test users** list may sign in at this point. Second, if they return to your app, your side learns of the refusal. For Sign in with Claude, which is in beta, what your app receives then is `access_denied`, so check the list when it appears during testing.